A user's choice in the browser gets back to Claude through a return value on the server in the Claude Agent SDK's TypeScript AskUserQuestion HTML previews demo:

```ts
{ behavior: "allow", updatedInput: { questions, answers } }
```

Producing it takes three steps: catching Claude's call to the `AskUserQuestion` tool, sending the question to the browser, and waiting until the user picks. The function in `server.ts` that does all three is the `canUseTool` callback.